The kiosk at a bowling alley shows one confirmation screen per action. When Claude asks to book a lane and reserve shoes in the same reply, the developer's code quietly drops the second request.

The Claude Messages API has parallel tool use (several tool calls per response) on by default, and it can be switched off instead. The flag `disable_parallel_tool_use` goes inside the `tool_choice` object; it is not a top-level request parameter. With the Python SDK:

```python
response = client.messages.create(
    model="claude-opus-5-6",
    max_tokens=1024,
    tools=tools,  # the kiosk's tool definitions
    tool_choice={"type": "auto", "disable_parallel_tool_use": True},
    messages=[{"role": "user", "content": "Book lane 4 and size 9 shoes."}],
)
```

Under type `auto`, Claude calls at most one tool per response and may answer in plain text. Under `any` or `tool`, it calls exactly one, though models without forced tool use return a 400 error for those two types.